Mei-Lin runs engineering for a language-tutoring app and wants a dashboard showing how many tokens each Claude reply consumed, including how much involved the cache.

The `MessageDeltaUsage` object in the Claude Messages API gives her four token counts, all cumulative:

- `input_tokens`: input tokens used.
- `cache_creation_input_tokens`: input tokens used to create the cache entry.
- `cache_read_input_tokens`: input tokens read from the cache.
- `output_tokens`: output tokens used.

The types differ in a way her parser must respect. Each of the three input counts is a number or null, with a minimum of 0, so her code checks for null before doing arithmetic on them. `output_tokens` is always a number. Because the values are cumulative, she treats each one as a running total rather than an increment.